# Code review: a policy helper that drops the login keys

**Context.** A pull request adds a `policyHelper` to a team's Claude Code `managed-settings.json`. A policy helper is an executable, named by an MDM policy or managed settings file, that Claude Code runs at startup to compute managed settings. The file already sets `forceLoginMethod` to `"claudeai"`. The contents of the `managedSettings` object that the helper emits are:

```json
{
  "permissions": {
    "disableBypassPermissionsMode": "disable"
  },
  "allowManagedPermissionRulesOnly": true
}
```

**Comment 1 (blocking).** Helper output replaces most settings in the policy or file, and this output contains no login keys. Copy the value across so that it still applies:

```json
{
  "permissions": {
    "disableBypassPermissionsMode": "disable"
  },
  "allowManagedPermissionRulesOnly": true,
  "forceLoginMethod": "claudeai"
}
```

Do the same for the values of `forceLoginOrgUUID`, `forceLoginGatewayUrl` and `gatewayInternalNetworks`.

**Comment 2.** The author proposes managing login from the claude.ai admin console instead. Console settings are remote settings, and these machines have a managed settings file. Where such a file or an MDM policy exists, Claude Code takes login keys from it, including keys that remote settings also set. Keys such as `forceLoginOrgUUID` therefore belong on the machine side.

**Comment 3.** Two groups of keys get nothing from the console on these machines. Claude Code doesn't use a remote value of the gateway login keys for the gateway sign-in, and it ignores a remote `allowedAdminConsoleOrgUUIDs`. Please remove the note in the pull request that says they can be edited centrally.